**Q: Which JSON Schema keywords can I put in an MCP tool's argument schema? I'd like conditionals and reusable definitions.**

Both are covered by SEP-2106, a Model Context Protocol (MCP) proposal created on 2026-01-06 that is now Final. For `inputSchema`, the schema of a tool's arguments, it enables:

- Composition keywords: `anyOf`, `oneOf`, `allOf` and `not`
- Conditional schemas: `if`/`then`/`else`
- Reference schemas: `$ref` and `$defs`
- Any other keyword that is valid in JSON Schema 2020-12

One condition remains. These keywords sit alongside `type: "object"`, which `inputSchema` still has to include because tool arguments are always objects. The SEP captures the design as accepted, and the current MCP specification and changelog govern any later changes.